**`focus: true` on a Claude Code mod's pane**

`focus: true` asks Claude Code to give keyboard focus to a pane, the sidebar or framed region a mod draws, when the mod opens it from a command or a press. Claude Code grants the request only while the prompt is empty and nothing else has keyboard focus, so a pane that appears mid-typing leaves the user's keystrokes alone. The user can also focus the pane without this option, by pressing Ctrl+X then Tab or by clicking it. In the terminal, clicking requires fullscreen rendering.